**Q: Writing a pre-flight validator for mid-conversation tool definitions on the Claude API. Which name and deferral mistakes come back as a 400?**

Check for these two around the `inline-tools-2026-09-15` beta, where a `tool_addition` block in an appended `role: "system"` message defines a tool in full.

First, a name collision across tool types. Redefining a same-name tool with a new description or schema is allowed and replaces it, but reusing a name for a different type of tool is a 400.

Second, a `tools` array in which every entry has `defer_loading: true`. That is a 400 unless two conditions hold together: the request sends the `inline-tools-2026-09-15` header, and `messages` contains a `tool_addition` block. Either one alone is not enough. Leaving at least one non-deferred tool in `tools`, such as a tool search tool, avoids this case entirely.